You have an agent (`agent_abc123`), an environment (`env_abc123`) and a $25.00 ceiling in mind. One shell command starts a Claude Managed Agents session (beta `managed-agents-2026-04-01`) from those three things. The ceiling is entered as `"2500"` cents, and the agent is identified by type and ID alone, without `version`.

```bash
HEADERS=(
  -H "Content-Type: application/json"
  -H "x-api-key: $ANTHROPIC_API_KEY"
  -H "anthropic-version: 2026-10-21"
  -H "anthropic-beta: managed-agents-2026-04-01"
)

curl -X POST https://api.anthropic.com/v1/sessions "${HEADERS[@]}" \
  -d '{"agent": {"type": "agent", "id": "agent_abc123"}, "environment_id": "env_abc123", "async_tools": {"type": "enabled"}, "budget": {"type": "limit", "max_list_cost": {"amount": "2500", "currency": "USD"}}}'
```

This is `POST /v1/sessions` with a `budget`, a field that can be added only at creation.